# Troubleshooting: a multi-package edit in Claude Code comes out inconsistent

**Symptom.** You used Claude Code to make a change that spans several packages of a monorepo, and the edits in one package follow different decisions from the edits in another.

**Check 1: Was the work split into one session per package?**

When each package gets its own session, Claude re-derives the decisions behind the edits every time it starts on a new package.

*Fix:* Put the whole change into one session. Hand Claude the edit to the shared code together with the call sites that depend on it, so the reasoning behind one edit is also the reasoning behind the others. If the session starts in one package and needs a sibling, `--add-dir` or the `additionalDirectories` setting lets Claude read and edit that sibling from the same session.

**Check 2: Did the decisions live only in the conversation?**

A long cross-package session compacts its context as it goes. Conversation history may not survive compaction, so something you and Claude agreed on early in the session may be gone by the time Claude reaches the last package.

*Fix:* Plan before editing. Begin in plan mode, in which Claude writes its plan to a file. After each compaction, Claude Code re-injects that plan file into the session. The plan therefore survives even where the earlier messages may not.

**How the two fixes relate.** Keeping a change in one session can make that session long, and long sessions are the ones that compact. Plan mode covers that risk: the single session keeps the edits under one set of decisions, and the plan file carries the plan across each compaction.